Routines in Claude Tag, the scheduled or run-once tasks that Claude runs on its own in Slack, are open to anyone in the channel. Any member can ask Claude to set up a routine, to list what's scheduled, or to disable one. When a routine runs, it uses the access that belongs to the channel. The access of the person who created it does not apply.